Hana's event-planning tool calls a weather service from several places, each with its own error handling. Some calls wait indefinitely, and others try to parse failed responses.

Since her tool is a TypeScript Model Context Protocol (MCP) server, she can adopt the single National Weather Service helper from the MCP weather server quickstart (TypeScript MCP SDK 2.0.0 or higher, Node.js 24 or higher):

```typescript
const USER_AGENT = "weather-app/1.0";

async function makeNWSRequest<T>(url: string): Promise<T | null> {
  const headers = {
    "User-Agent": USER_AGENT,
    Accept: "application/geo+json",
  };

  try {
    const response = await fetch(url, {
      headers,
      signal: AbortSignal.timeout(30_000),
    });
    if (!response.ok) {
      throw new Error(`HTTP error! status: ${response.status}`);
    }
    return (await response.json()) as T;
  } catch (error) {
    console.error("Error making NWS request:", error);
    return null;
  }
}
```

`AbortSignal.timeout(30_000)` limits the wait. A response that isn't `ok` throws, and a good one is returned as parsed JSON typed `T`. The `catch` block returns `null`, so callers check for that. It logs with `console.error`, which writes to stderr and is safe for STDIO-based (standard input/output) servers, where writing to stdout would corrupt the JSON-RPC messages.